# Self-test: SDK browser and computer toolsets beyond the basics

Cover the answers and check your recall of the beta browser and computer toolsets in the Anthropic Python and TypeScript SDKs.

**1. Your own loop, not the tool runner, receives a call whose `toolset_name` is `computer`. What answers it?**
The `tool_result` method of the instance whose `toolset_name` is the same value. TypeScript code uses `toolResult` and `toolsetName` on the instance.

**2. That loop has one `failed` flag per turn. What is wrong?**
Failures must be tracked per toolset within each turn. A skipped call also needs the skipped-call text of its own toolset, browser or computer.

**3. Name the async toolset classes in the Python SDK.**
`BetaAsyncAbstractBrowserToolset20260801` and `BetaAsyncAbstractComputerToolset20260801`.

**4. Where does `cache_control` for a toolset's `tools` entry go?**
In the `tool_configs` constructor option, spelled `toolConfigs` in TypeScript. The other options shared by both classes are `configs`, for enabling members (individual tools), and `confirm`, for approving or refusing calls.

**5. Can you enable another member on an existing instance?**
No. Options can't change after construction.

**6. A browser driver's state report lists two tabs with the same ID. Who catches it?**
The API, which rejects the report. The SDK has no check for unique tab IDs or for the number of tabs, and its check that one tab is active doesn't always happen.